After copying the approval dictionary to build the result dictionary, a developer on a subtitle-publishing tool changed the `type` and left the ID key alone. Both messages concern the same request, to publish a caption file, so she assumed they would share the key.

In Claude Managed Agents the value is shared and the key is different. The agent requests a client-run tool through an `agent.custom_tool_use` event, and both replies point at that event's `id`. The `user.tool_confirmation` event carries it in `tool_use_id`, while the `user.custom_tool_result` event carries it in `custom_tool_use_id`.

```python
confirmation = {
    "type": "user.tool_confirmation",
    "tool_use_id": event.id,
    "result": "allow",
}
result = {
    "type": "user.custom_tool_result",
    "custom_tool_use_id": event.id,
    "content": [{"type": "text", "text": "Captions published."}],
}
```

The Anthropic Python SDK sends each through `client.beta.sessions.events.send`. For a call whose `evaluated_permission` is `"ask"`, the confirmation goes first and the result follows only after approval.